**I named my hook's event `posttooluse` in my Claude Code plugin. It loads fine and then nothing ever happens. Capitalization shouldn't matter, should it?**

It matters. Hook event names in Claude Code are case-sensitive and must match exactly, so write `PostToolUse`.

While you're in the hook's definition, check the `matcher` as well. For a tool event such as `PostToolUse`, the `matcher` has to match the name of the tool. These are the two parts of the definition to confirm when a plugin hook loads without error but never fires. It's also worth opening the plugin's details in `/plugin`, where a note beginning `Its hooks.json hooks do not run` points to a different cause: another enabled plugin with the same name.